# Bookkeeping and escalation in the math-proof siege protocol

In the siege skill of the math-proof plugin for Claude Code, the main session acts as an orchestrator that does no mathematics. Judge sub-agents plan each round and maintain a ledger of proved, refuted and open claims, and worker sub-agents answer the judge's questions. A Python bookkeeping script supplies a mechanical verdict that the orchestrator acts on.

That script is scripts/ledger.py, normally called as `python3 ${CLAUDE_SKILL_DIR}/scripts/ledger.py`. Two fallbacks cover an unfilled placeholder. The first is the path `${CLAUDE_PLUGIN_ROOT}/skills/siege/scripts/ledger.py`. The second is a Glob under ~/.claude for `**/skills/siege/scripts/ledger.py`, where the newest match wins.

One decision that belongs to the script concerns early conclusions. From round MIN_ROUNDS on, the judge is free to conclude. In earlier rounds a conclusion needs an audited chain in the ledger, and the script rules on whether one is there.

A separate threshold, ESC_ROUND, marks the escalation round. Provided the loop has not ended, from that round on the cap on questions per round goes up, all workers are of the `math-proof-worker-deep` type, and the plan brief includes its escalation clauses.

By default both thresholds fall on round 4, since ESC_ROUND and MIN_ROUNDS are each 4. The remaining defaults are WAVE = 4, WAVE_DEEP = 10, MAX_ROUNDS = 14, REFINE_STEPS = 2 and MAX_COMMIT = 9. All seven can be overridden by name in the invoking message, so the two thresholds can be moved independently.